A developer building a command-line commit-message helper in Ruby already receives Claude's answer piece by piece, but has written a tangle of branches to dig the words out of every event. All the tool needs is to print the words as they show up.

The Anthropic Ruby SDK has streaming helpers that replace those branches. The object returned by `anthropic.messages.stream(...)` exposes several conveniences, including accumulation and SDK-specific events. One helper, `stream.text`, iterates over just the streamed text from the Claude API:

```ruby
anthropic = Anthropic::Client.new
stream = anthropic.messages.stream(
  max_tokens: 1024,
  messages: [{role: :user, content: "Write a commit message for a typo fix."}],
  model: Anthropic::Model::CLAUDE_OPUS_5_6
)

stream.text.each do |text|
  print(text)
end
```

Each value passed to the block is a piece of text, so `print(text)` is the whole display logic.